**Q: Am I right that once Merch Maker shows its designs in Claude, they're take-it-or-leave-it? I assume any changes mean opening a design program.**

No, the first options are not final. With Merch Maker, the custom merch plugin on the Claude marketplace, you pick the design options that you like and then refine them in plain words, describing the changes you want. When you are happy with the results, you save them to a collection. The plugin's listing describes it as meant for people and teams who want branded merch without a design tool, so choosing, refining and saving are all part of the conversation with the plugin.